The team behind a 3D-printing service's support agent keeps rewriting a rarely used refund tool, and wants those edits not to break chats already open on Claude Sonnet 5.6.

Marking the tool `defer_loading: true` gives them room. On models with preserved thinking, the prefix check verifies that what preceded Claude's thinking hasn't changed. A deferred tool stays outside that check, and outside Claude's context, until a message or a tool search result refers to it. Up to that point, the tool can be added, updated, or removed without counting as a change. Once something has referred to it, each of those edits does count.

Two traps remain. Flipping `defer_loading` on or off in a running conversation counts as changing `tools`, so the flag should be set for new chats. And at least one declared tool has to be non-deferred, or the request can get a 400 error that names `defer_loading`.